**Which failures leave the outcome of an upload in doubt?**

*Plugins API on Claude Platform. When do I actually need to go and look at what got stored?*

Three cases call for it. The first is a `5xx` response, apart from a `503` with `error_code: "registration_pending"`, which already tells you that the files were stored. The second is a lost response, where your code never saw the server's answer. The third is an error that might follow your own retry, because an earlier attempt could have stored the upload even when the last response says nothing was stored.

That third case can occur without any retry code of yours: by default the SDK and the `ant` CLI resend failed requests, and one call can send the upload up to three times while showing you only the last response.